Sometimes a Claude connector refuses a tool that needs the user's account, yet no auth prompt appears: the refusal message simply goes to the model as the tool's result and Claude carries on. That is how Claude handles an application-level tool failure. It happens when the MCP server answers with HTTP status `200` and a result like this one:

```json
{"isError":true,"content":[{"type":"text","text":"Please sign in"}]}
```

The wording of the text makes no difference to sign-in. In lazy authentication, where OAuth waits until a protected tool is invoked, this mistake is wrapping the refusal in a `200` tool error.